What the market expects from an earnings report can be read from the move implied by options, and an analyst's own scenarios should be held up against that number. Past behavior is a second reference point, since earlier reactions to earnings help calibrate expectations; a suggested search for finding them is "[company] earnings reaction history". This guidance for Claude comes from the Important Notes of earnings-preview, a skill in the earnings-reviewer plugin of Anthropic's anthropics/financial-services repository.